Cost, timeline and quality risks are what make modernization hard to start even when customers see it as clearly necessary, according to Hyosup Bae. The work in question typically includes stored procedures longer than 10,000 lines that need a modern database, Oracle Forms screens due for a React rebuild, and the retirement of MiPlatform, the proprietary UI platforms dominant in Korean enterprise IT twenty years ago and now at end of service. Such requests arrive at LG CNS, where Bae is Director and Head of Build Center.